**`content.type` of `base64` in an Inference hooks file frame**

`base64` as the `type` of `file.content` signals that the frame includes the upload itself. The `data` field then holds the entire file, exactly as the upload route received it, encoded as padded base64 following RFC 4648 section 4:

```json
"content": {
  "type": "base64",
  "data": "aGVsbG8="
}
```

Anthropic doesn't check these bytes. They are whatever the caller sent, so they may be malformed or crafted to harm a parser on the AI security server. File checks are a beta feature of Inference hooks, which are available only to Claude Enterprise organizations.